Being told that your bucket can't store Cases and transcripts is a reason to contact your Anthropic account team. So is being told that storage can't be attached for transcripts yet, or seeing "Another organization's External Storage" as the sole failed check. Otherwise, correct whatever the failed checks name and resave the workspace in the Claude Console. These rules cover an Enterprise Frontier Safeguards (beta) Amazon S3 bucket whose roles don't carry fixed names such as `anthropic-efs-ingest`, refused under **Safety Case and Transcript storage**.